The breakdown-diagnosis skill of Anthropic's Claude for Manufacturing plugin gives Claude three rules for weak evidence. Terse close-out notes such as "fixed," "repaired" or "OK now" are not to be over-read; their coverage is reported honestly. For ambiguous photos, Claude describes what is visible and names what cannot be told apart from the image. When the evidence supports two candidate causes equally, both are presented and the tie is not broken artificially.